**Who discloses what the analysis finds**

Telling others about the findings is the user's job, not the agents'. The agents work under an instruction that rules out both publishing and reporting anything, so disclosure stays with the person running the session. That division of responsibility applies to the attack surface analysis in Anthropic's Claude Security plugin for Claude Code.